A researcher wants his personal Claude Code plugin to remove two parts of the system prompt and move another to the top. It works at home and has no effect on his university's managed workstation.

On that workstation the sec-default mod continues `prompt.compose` past the user tier, where his plugin sits. The system prompt's list of sections is then whatever the organization's tiers, the built-ins and the engine's own composition make it. A person's plugin cannot drop, reorder or rewrite a section, change the facts the list is composed from, or answer with a list of its own. There is a side effect as well. The engine raises `prompt.compose` only when some loaded plugin hooks it, so wherever sec-default is seated, every render of the system prompt runs the chain.